Before a Monday meeting, a wealth firm's research assistant must benchmark a company against its peers, value it, summarize its latest quarter and fit a profile on a single page. She usually writes four long prompts for Claude from memory.

Anthropic's financial services plugins include a Skill, invoked with a slash command, for each job. After adding the plugins to Claude, she can type:

```
/comps [company]
/dcf [company]
/earnings [company] [quarter]
/one-pager [company]
```

`/comps` runs a comparable company analysis, and `/dcf` builds a DCF (discounted cash flow) valuation model. `/earnings` generates a post-earnings update report and takes a quarter as well as the company. `/one-pager` creates a one-page company profile. She swaps each bracketed placeholder for the real value. Qualified professionals should review the AI-generated analysis before it is used in decision-making.